**Checking a session token from a wrapper script without a JWT library**

A wrapper script executes inside a Claude Code session ahead of Claude itself, and it can get verified token claims without a JWT library. In self-hosted environments (public beta, Team and Enterprise plans), the runner binary removes the prefix, validates the signature with the JWKS endpoint's keys, tests expiry and emits JSON claims. Signature and expiry are the only checks made. If access depends on the issuer, audience or role, compare `iss`, `aud` and `ccr:role` from that JSON explicitly. The subcommand that does this work is `self-hosted-runner decode-token`.

```bash
claims=$("$CLAUDE_RUNNER_CLAUDE_BIN" self-hosted-runner decode-token) || exit 1
[ "$(echo "$claims" | jq -re '.iss')" = "ccr" ] || exit 1
```